An HR generalist wants one package of instructions for Claude that covers onboarding, offboarding and leave requests, but any given conversation concerns just one of them. For a skill (custom instructions defined in a SKILL.md file) that spans several distinct processes or options, Anthropic's guide "How to create Skills" recommends a "menu" approach. SKILL.md describes what is available and points, by relative path, to a separate file for each process. Claude then reads only the file relevant to the user's task and leaves the others untouched for that conversation, which keeps unnecessary content out of the context window. The guide's docx example links a file this way:

```markdown
Read [`docx-js.md`](docx-js.md)
```

He would write three files and three such links, each with a short explanation.